**Web search in Claude: links that do not function**

Web search in the Claude apps produces conversational answers containing direct citations, source links for further reading and, when appropriate, relevant quotes. It is offered on models such as Sonnet 5.5, Opus 4.7 and Fable 5. Among the feature's stated limitations is one about links: occasionally, a website link may not function.